**How to delete a file from the Claude API with curl**

These steps apply to the direct Claude API at `api.anthropic.com`.

1. Store your API key in the shell variable `ANTHROPIC_API_KEY`.
2. Store the ID of the file you want to remove in `FILE_ID`. This value fills `file_id`, the single path parameter of the Delete File endpoint. It is a string, and it goes at the end of the URL.
3. Send the request:

```bash
curl https://api.anthropic.com/v1/files/$FILE_ID \
    -X DELETE \
    -H 'anthropic-version: 2026-10-21' \
    -H "Authorization: Bearer $ANTHROPIC_API_KEY"
```

The `-X DELETE` option sets the HTTP method. The first header names the API version `2026-10-21`, and the second passes the key as a bearer token in `Authorization`.

4. Read the reply. When the deletion succeeds, the status is HTTP 200 and the JSON body looks like this:

```json
{
  "id": "file_011CNha8iCJcU1wXNR6q4V8w",
  "type": "file_deleted"
}
```

Here `id` names the file that was deleted, and `type` reads `"file_deleted"`.

5. If the request fails, inspect the response body. Delete File has its own specific error codes, such as `cmek_key_disabled` and `organization_on_hold`, and such a code is the value of `error.details.error_code`. To find it, open the `error` object, then `details`, then read `error_code`. The endpoint can also return the general HTTP errors that any Claude API method can return, so a failure does not always correspond to one of the specific codes.